**MCP tools: a size ceiling and a retry gap**

MCP tools have two pitfalls on a self-hosted Claude Managed Agents server. One concerns size: a result above the 8 MiB limit is refused, and the model reads an error where the result would have been. The other concerns connections: some that fail aren't retried. When that leaves an agent without its MCP tools, a new session might be needed to get them back.